**Q: I'm using connectors to build my /my-voice profile in Claude Cowork, with no folder of samples. I assume a project only matters for people working from files?**

Create a project in both cases. The project keeps your voice profile and your later corrections attached, and that holds whether Claude reads your writing through connectors or from an exported folder of samples. It's the working folder that is optional when you use connectors. The project matters because `/my-voice`, the custom skill that stores how you write, starts out as a snapshot and improves through the corrections you feed back after editing Claude's drafts. You want those corrections to stay with the profile.